**Q: Beginner question. My coding agent on the Claude API picks up a README from a repo nobody on the team has vetted. Can I paste it into the system prompt for context?**

No. If your user wouldn't expect Claude to trust a file, send it only in a `tool_result` block, the content block that carries a tool's output back to Claude. That rules out the system prompt and ordinary message text for this README.

The test is the user's expectation of trust, so an unvetted repository's file qualifies. If such a file turns out to contain injected text and you remove that text from the history, also remove every thinking block (Claude's returned reasoning) after the first place it appeared. Claude then works without that reasoning.